**How to enable data access as a Claude for Education Primary Owner**

This procedure applies to Claude for Education, Anthropic's commercial product for universities. It is carried out by the Primary Owner, the role that the university's organization designates to manage Claude for Education accounts and all their associated data.

**1. Check what is off by default.** Three capabilities are disabled on Claude for Education unless they are enabled later:

- Primary Owner Data Exports
- Audit Log
- Thumbs Feedback

These defaults reflect Anthropic's standard approach to Claude for Education.

**2. Confirm that the university needs the access.** Anthropic recognizes that universities may have legitimate needs to access data, and the request process exists for those situations.

**3. Know what an export can hold.** A data export gives access to user data. It may contain users' conversations with Claude, the files they uploaded, and their usage patterns.

**4. Contact Anthropic support.** The Primary Owner needs to reach out to Anthropic support to request the access and have it enabled. Holding the Primary Owner role does not make these three capabilities available from the start, since each one begins in the disabled state.

For example, a Primary Owner who wants exports of user data asks Anthropic support for Primary Owner Data Exports. One who wants the Audit Log or Thumbs Feedback goes through the same channel.